**Troubleshooting: a Claude request throws in a `LanguageModelSession`**

*Applies to:* Swift apps using Claude for Foundation Models (`ClaudeForFoundationModels`), the beta package for the OS 27 betas (iOS, macOS, visionOS, watchOS) and Xcode 27 (beta), whose APIs may change before general availability.

*Symptom:* `session.respond(to:)` throws on a session built with `ClaudeLanguageModel`, and it is unclear which kind of failure occurred.

*Check whether the error is a `ClaudeError`.* When a provider error has no equivalent among Apple's Foundation Models `LanguageModelError` values, the package throws it as a `ClaudeError`. One example is `ClaudeError.attestationUnsupported`, thrown when `.appAttest` authentication runs in a simulator or on hardware without a Secure Enclave. An app can match such cases in `catch` clauses and give each its own product flow.

*Check what lands in the general clause.* Once the `ClaudeError` cases are matched first, the last `catch` receives Foundation Models errors (guardrails, context length, decoding) and transport errors.

```swift
do {
  let response = try await session.respond(to: prompt)
  print(response.content)
} catch ClaudeError.missingCredential {
  // A ClaudeError case, matched by name.
} catch {
  print(error) // Framework or transport failure.
}
```

*If the package itself seems at fault:* open an issue on the `anthropics/ClaudeForFoundationModels` repository, where bug reports and feedback are welcome. Issues are triaged and addressed on a best-effort basis, which is also how the package is maintained overall. It comes as is, and the project does not take external contributions, so report the problem as an issue instead of submitting a fix.